Model support for strict tool use has no gaps: the Messages API offers it for all Claude models. The feature is turned on with `strict: true` on a tool definition and makes Claude's tool inputs follow the tool's JSON Schema. Supported model IDs include `claude-fable-5-2`, `claude-opus-4-8` and `claude-haiku-4-5-20251001`. Its status is stable.